**What comes back from `getEnvelopes` in the contract-review skill?**

A list of envelopes, each with five fields. The DocuSign reference file `docusign-fetch.md`, part of the contract-review skill in Anthropic's Small Business plugin (anthropics/knowledge-work-plugins), says that the DocuSign MCP tool `getEnvelopes` returns envelopes with `envelopeId`, `emailSubject`, `createdDateTime`, `status` and `recipients`. The skill makes this call to list envelopes in `sent` or `delivered` status, meaning those awaiting recipient action. Of the five fields, `envelopeId` is the one the skill passes on to a second tool, `getEnvelope`, when it needs the full details of one envelope.